Matching live text to the finished reply by comparing strings is the workaround inside a gardening-advice widget on Claude Managed Agents, and it fails whenever two replies start alike.

Event deltas (beta, header `managed-agents-2026-04-01`) make matching by identifier reliable: `event_start.event.id`, every `event_delta.event_id`, and the buffered `agent.message`'s `id` are the same value. Note the `id` on `event_start`. Append each `delta.content.text` at `(event_id, delta.index)`, where the first delta creates the entry, and render the running text. When the buffered message arrives, discard the preview and render its content.

In Python, with events parsed as dictionaries and `render` as the widget's own function:

```python
if event["type"] == "event_delta":
    key = (event["event_id"], event["delta"]["index"])
    previews[key] = previews.get(key, "") + event["delta"]["content"]["text"]
    render(key[0], previews[key])
elif event["type"] == "agent.message":
    for key in [k for k in previews if k[0] == event["id"]]:
        del previews[key]
    render(event["id"], event["content"])
```